Cleaning up Google Cloud resources after a configuration change calls for one exception. Anthropic keeps needing an old key or bucket for data stored earlier, so deleting it, disabling it or withdrawing the granted access has to wait. The rule covers any Cloud KMS key or Cloud Storage bucket whose setting was replaced, removed or turned off in Enterprise Frontier Safeguards (EFS), the beta feature on Google Cloud's Agent Platform that holds encrypted copies of covered prompts and responses in the customer's buckets.